**Querying financial data in natural language**

Accounting teams that want to ask about their financial data in ordinary language, get audit support, or produce flux analyses accompanied by detailed commentary can do so through a chat interface if they use Campfire's accounting software. Campfire integrated Claude to power this interface, which is named Ember AI and is described in Anthropic's case study on the company.